`ce-plugins-2026-09-01` is a beta header value that alters one spelling in Claude Enterprise Plugins API responses:

```http
anthropic-beta: ce-plugins-2026-09-01
```

With it, `content_scan.reason` values use hyphens in place of underscores, so `credential_exposure` arrives as `credential-exposure`. Certain releases of the SDK and the `ant` CLI attach the header without being asked. Upgrading to a release that does not attach it changes the values that come back.